Will a bigger allowance always wake a stalled job? The developer of a furniture-assembly manual checker assumed so and wired a single "add funds" button to the session.

The stalled jobs are workflow runs, executions of programs that an agent writes to run many agents, in the Claude Managed Agents dynamic workflows beta (header `managed-agents-2026-04-01`). Runs that the session's budget paused resume once the budget is raised or removed. Two cases break the button:

- **An interrupt also paused the run.** A budget change doesn't resume it. Raise or remove the budget first, since a `user.message` returns 400 while the session is `idle` with `budget_reached`, then send a `user.message` asking the agent to continue its runs.
- **The session's usage includes a model with no list price.** Raising the budget doesn't resume the runs; only removing it does.